A DeFi analyst uses the same wallet address on Ethereum, Arbitrum and Polygon. When she looks it up in TRES Finance, the record says `ethereum`, and she suspects she cannot configure the other chains separately.

She can. The tres-settings-management skill of the TRES Finance plugin for Claude Code explains that an internal account's `parentPlatform` is the top-level chain family, not a single network. The value `ethereum` covers Ethereum, Arbitrum, Polygon and others. A single wallet address on the `ethereum` parentPlatform can have platform-specific settings for each L2.

In practice, she passes the wallet's `id` as `internalAccountId` to `setPlatformSettings` together with the chain she means, such as `platform: ARBITRUM` in one call and `platform: POLYGON` in another.